**`the request cannot be approved for this organization`**

`the request cannot be approved for this organization` is an `error_description` that can come with `access_denied` in Claude Platform OAuth linked billing (beta). It means that the Claude organization the person selected can't approve the app. Unlike `the user declined the request`, which covers several causes, this text identifies the problem. Ask the person to select another organization.